**How does `/legal-clinic:memo` wrap up? Does it pick the next move?**

It lays out options, and the lawyer picks. The memo skill in Anthropic's claude-for-legal legal-clinic plugin tells Claude to end with the next-steps decision tree defined in the `## Outputs` section of CLAUDE.md. The tree has five default branches: draft the X, escalate, get more facts, watch and wait, and something else. Claude is told to customize the options to what the skill just produced, treating those five branches as a starting point and not a lock-in.